A finance director requests a standalone valuation workbook and wants to change an assumption later and watch the result move. She also has no house colors to impose. The dcf-model skill in Anthropic's financial-services repository gives Claude three instructions for the construction stage of a discounted cash flow (DCF) model. Claude is to build the Excel model using openpyxl, the Python library the skill uses for standalone .xlsx files, writing formulas and not hardcoded values. A revenue projection, for example, takes the form `=D29*(1+$E$10)`. Claude is also to follow the xlsx skill conventions for formula construction and formatting. Fill colors are applied only if the user requests them or specific brand guidelines are provided. Under that rule, the director would need to ask for shaded cells if she wants them.